The ASM schema overview of the instrument-data-to-allotrope skill, in Anthropic's bio-research plugin, sketches in Python how to validate Allotrope Simple Model (ASM) output against the official schemas. The sketch imports `json` and `jsonschema`, loads the output file and reads the schema URL from the manifest. Its comments warn that it is simplified and that full validation requires resolving `$ref` references.

```python
import json
import jsonschema
from urllib.request import urlopen

# Load ASM output
with open("output.json") as f:
    asm = json.load(f)

# Get schema URL from manifest
schema_url = asm.get("$asm.manifest", {}).get("$ref")
```